Any model you see listed in Slack when working with Claude is one your organization permits. The filtering happens before the list reaches you, whether you're looking at the options Claude proposes for switching a conversation or at the selector for one-to-one direct messages on the **Home** tab of the Claude app (shown when your organization has model selection enabled). This pre-filtered display is how Claude Tag presents models on Team and Enterprise plans. Free, Pro, Max, and Ultra plans and third-party deployments don't have Claude Tag.